**I remember the Kahoot! plugin for Claude having five tools, with creating and updating handled by the same one. Have I got that right?**

Yes, the count is five, and a single tool name covers both creating and updating. The Kahoot! plugin's listing in the Claude marketplace shows these tools:

- `create_or_update_kahoot`
- `get_kahoot`
- `get_kahoot_editor_url`
- `get_workspaces`
- `preview_kahoot`

Three of the names begin with `get_`, one begins with `preview_`, and `create_or_update_kahoot` is the combined one. A kahoot here is the multiple-choice activity that the listing says the plugin generates.